A string `model` value comes back as an object when Claude Managed Agents (beta) creates an agent. The response fills in defaults for whichever `model` fields the request omitted. For a request that sets the model to `"claude-opus-5-6"` and nothing more, the returned object is:

```json
{
  "id": "claude-opus-5-6",
  "effort": { "type": "medium" },
  "speed": "standard"
}
```

The string you sent becomes `id`. The `effort` and `speed` entries are the defaults that the API added for this model.